A **policy for new workspaces** lets an Anthropic organization require customer-owned storage for every new workspace that keeps Sealed Safety Data. Customer-owned storage is part of Enterprise Frontier Safeguards (EFS), which is in beta, and it keeps a workspace's Sealed Safety Data in a bucket in your own cloud account. The requirement applies to new workspaces that keep this data.